**Q: What kinds of tools can I list on a Bedrock agent in Anthropic's Terraform provider?**

The resource is `anthropic_beta_bedrock_agent`, which represents a Managed Agents agent on Amazon Bedrock in the public beta provider `anthropics/anthropic`. Each entry in its `tools` list has four attribute blocks available, and all of them are optional: `agent_toolset_20260401`, `custom`, `mcp_toolset` and `memory_toolset_20261030`. The digits at the end of two of those names are part of the identifiers, so type them exactly. The provider's example agent lists a single entry, the agent toolset with an empty object:

```terraform
tools = [{ agent_toolset_20260401 = {} }]
```